A principal investigator preparing an NIH-funded heart drug trial notices that his earlier studies enrolled mostly men, and he asks what the new protocol must say about reaching a broader group. Section 5.5, "Strategies for Recruitment and Retention," of the NIH/FDA protocol template in Anthropic's Clinical Trial Protocol skill asks for specific strategies to recruit and retain historically under-represented populations. The template gives two purposes: meeting the target sample size, and conforming with the NIH Policy on Inclusion of Women and Minorities as Participants In Research Involving Human Subjects. It also asks for a figure, namely the number of women and minorities expected to be recruited. On what the template calls "those rare occasions where women and/or minorities will not be recruited," the protocol should provide justification instead. He therefore writes out named strategies and expected counts.